Exam season is two weeks away for an essay-grading platform, and the team plans to point all traffic at `claude-fable-5-2` overnight. They assume the headroom they have on `claude-fable-5` comes along.

Two capacity checks belong before that cutover. First, Claude Fable 5.2 has its own rate limit. It is separate from the one that Claude Fable 5.1 and Claude Fable 5 share, so look up the limit for Claude Fable 5.2 before production traffic moves. Second, Priority Tier supports Claude Fable 5 but does not support Claude Fable 5.2. If the organization has a Priority Tier commitment, requests to Claude Fable 5.2 can't rely on it, and the team needs to plan that capacity separately.